**Q: Claude Code sessions get 503s, and the self-hosted Agent Proxy logs `agent_proxy_hook_failed`. Meaning?**

Your request hook failed, and the affected requests were answered with 503. The request hook is the `request` file installed in the proxy's hooks folder. To see how it failed, read the `reason` field on the `agent_proxy_hook_failed` line. It holds one of these values: `start`, `exit`, `response`, `timeout`, `busy`, `body`, `body_timeout`, `files`, or `canceled`. Then run the hook on a sample request, following the steps for testing a request hook, to see the failure for yourself.